**Q: Minimal server.json for a remote MCP server on the MCP Registry? Just show me one.**

Here is a small `server.json` for publishing a remote Model Context Protocol server to the MCP Registry, which is in preview:

```json
{
  "$schema": "https://static.modelcontextprotocol.io/schemas/2025-12-11/server.schema.json",
  "name": "com.example/acme-analytics",
  "title": "ACME Analytics",
  "description": "Real-time business intelligence and reporting platform",
  "version": "2.0.0",
  "remotes": [
    {
      "type": "streamable-http",
      "url": "https://analytics.example.com/mcp"
    }
  ]
}
```

The top of the file holds the schema reference plus the server's `name`, `title`, `description` and `version`. The `remotes` array is what makes it a remote listing: this entry uses the Streamable HTTP transport and points at the endpoint. Replace the values with your own, use a namespace in `name` that you control, and make sure the `url` is publicly accessible.